**Briefing: how /draft-response handles escalations**

*Subject.* The /draft-response skill in Anthropic's customer-support plugin (anthropics/knowledge-work-plugins) drafts replies to customers, including a case such as `/draft-response Customer escalation — their integration has been down for 2 days`.

*Content.* An escalation reply acknowledges how severe the problem is and how frustrated the customer is. It takes ownership with no deflecting or excuse-making, lays out a clear action plan with a timeline, and identifies the person accountable for resolution. A meeting or call is offered when the severity warrants one.

*Tone.* The skill assigns escalations a tone it names Executive, described as composed, ownership-taking, plan-presenting and confident. Nearby situations get other tones. An issue or outage takes the Urgent tone, which is immediate, transparent, actionable and reassuring. A delayed delivery takes the Accountable tone, which is honest, apologetic, action-oriented and specific. Bad news takes the Candid tone, which is direct, empathetic, solution-oriented and respectful.

*Customer state.* Frustrated or escalated customers form their own relationship stage in the skill. For them it calls for extra empathy and acknowledgment, urgency in response times, concrete action plans with specific commitments, and shorter feedback loops.

*Length.* The skill sets no paragraph cap on an escalation response. It can be as long as needed to be thorough, but it should be well-structured with headers. The Executive tone is a separate matter from the length guideline for executive communication, which says that shorter is better and limits the message to 2-3 paragraphs of data-driven writing.